If a key still makes Claude Code wait for a second keystroke after some of its chords were unbound, other chords beginning with that key remain bound. Partial unbinding leaves chord-wait mode in place. The leftover chord may belong to a different context, meaning another area of the app: `ctrl+x ctrl+b`, for example, is defined in `Task` and must be set to `null` in a `Task` block. One chord in any active context is enough to reserve the first key, called the prefix, and it is free for single-key use when all of its chords are unbound.